`$client->beta->agents->versions->list()` returns the versions of a Claude Managed Agent in the PHP SDK, given the agent ID. Chaining `pagingEachItem()` lets a `foreach` loop walk through all of them. Every item has a `version` and an `updatedAt` date, which accepts `->format(DateTimeInterface::ATOM)` for printing.

```php
foreach ($client->beta->agents->versions->list($agent->id)->pagingEachItem() as $version) {
    echo "Version {$version->version}: {$version->updatedAt->format(DateTimeInterface::ATOM)}\n";
}
```